When an in-scope SEP, a proposal in the Model Context Protocol's SEP process, is triaged or closed by the Progressive Disclosure Working Group, a written rationale must accompany the decision. No group consensus is needed for this step, because triage and closure are autonomous decisions of the WG Leads. Their authority here covers only SEPs that fall inside the group's scope.